**What does a directory listing get me, and can I just publish there myself?**

We'd like people to discover our connector while they're in Claude rather than us emailing a URL around.

**Answer:** The directory is the route for that, but publishing isn't immediate. You submit your MCP (Model Context Protocol) server for review, and it is published in Claude's directory only after Anthropic approves it. Once listed, the connector can be found in claude.ai on the web, the Claude desktop and mobile apps, and Cowork. Anyone on a paid Claude plan can submit, and on Team and Enterprise plans an Owner submits. A remote server, meaning one that you host and that is reachable over the internet, is the recommended kind for a directory listing.